`access_policies` is the access-control mechanism going forward for the Claude for Office add-in, which administrators configure with the claude-for-msft-365-install plugin from Anthropic's `anthropics/financial-services` GitHub repository. Its value is a JSON list of statements. Each statement either allows or denies something, and the plugin describes the statements as IAM-shaped. Together they decide which add-in features are available and under what conditions.